**Why does my plugin's skill show up with a prefix in the Agent SDK?**

*I wrote a skill called `greet` inside a plugin, loaded the plugin with the Claude Agent SDK, and now it's listed as `my-plugin:greet`. Did I misconfigure something?*

Nothing is misconfigured. The Claude Agent SDK automatically namespaces every skill that comes from a plugin, placing the plugin's name in front of the skill's name with a colon between them. A skill named `greet` in a plugin named `my-plugin` therefore becomes `my-plugin:greet`. The prefix exists to avoid conflicts between skill names. You don't add it yourself, but you do need it when you call the skill directly: the prompt is `/my-plugin:greet`. The `skills` list in the session's init message shows the prefixed form too.